**Q: I clicked an .html file in the Code tab's Files pane and it rendered as a live page, JavaScript and all. How do I stop that, for me or for everyone?**

Claude Desktop v19.56994.1 (December 22, 2026) changed this in third-party (3P) deployments: HTML files in the Code tab's Files pane open as a preview, and the preview runs their scripts. As a user, you can turn this off in the pane's menu.

Admins have two settings, which cover different files:

- `disableRemotePreviewScripts` keeps the scripts off for SSH and WSL files.
- `disableNonessentialServices` turns off previews of local files.